Error responses from the Claude API share one parent type in Java, so handling them all does not require listing exception classes one by one. In the Anthropic Java SDK, that shared parent is `AnthropicServiceException`. Code that must also react to a connection failure needs the wider type: the SDK reports that failure with a subclass of `AnthropicException`, the class from which the exceptions for all failed requests descend. The handler below, where `params` holds the message request, targets error responses.

```java
try {
    client.messages().create(params);
} catch (AnthropicServiceException e) {
    System.out.println("The Claude API answered with an error");
    throw e;
}
```